**`GET /api/oauth/usage` on a Claude Desktop on 3P gateway**

`GET /api/oauth/usage` is an optional endpoint that a self-hosted LLM gateway can implement for Claude Desktop on third-party (3P). With it in place, users see their own limits in the app and get a notice when they are near one. One exception applies: the endpoint isn't used when the app authenticates to the gateway with a static API key.